**Does an MCP server's OAuth token endpoint need TLS to work with Claude Code, even for local development?**

Not at the exempt local addresses. On the v2 MCP runtime, Claude Code's default is to send an OAuth token request only when the token endpoint is served over HTTPS or sits at one of these:

- `localhost`
- `*.localhost`
- `127.0.0.1`
- `::1`

An `http://` token endpoint anywhere else, such as `http://192.168.1.50:8123/oauth/token`, makes Claude Code stop before the request is sent, with an error starting `Refusing to send credentials to non-https token endpoint`. One version caveat applies: before v2.1.348, Claude Code also refused an `http://` token endpoint at `*.localhost`.